For months, a graduate student named Kwame has used Claude without paying. With his thesis due, he wants a paid individual plan and wonders whether he has to register again under a different email address.

He can move to the Claude Max plan from the free account that he already has. Max is a paid plan for individual consumers, offered in 5x and 20x usage tiers. As an existing free user, Kwame does the following:

1. Log in to his Claude account.
2. Select "Upgrade to Max."
3. Choose the 5x or 20x usage tier.
4. Enter payment information.
5. Confirm the subscription.

Afterward, the Max subscription renews automatically at the end of each billing period by default, and he can cancel it at any time.